**Q: New to this. How do I give Claude the code execution tool in an API request? Do I write a schema for it?**

In the Claude Cookbook's "Cost Optimization on the Claude API" notebook (August 9, 2026), the definition has only a `type` and a `name`, and it goes into the request's tools list next to your own tools. In Python:

```python
code_exec = {"type": "code_execution_20260120", "name": "code_execution"}
tools = TOOLS + [code_exec]
```

`TOOLS` is the list of your own tool definitions. Measure the effect on your workload before keeping it. On the notebook's claims-adjudication eval, adding this tool to the Sonnet, medium-effort, cached configuration still passed 10/10, but cost rose from about $500 to $589 and $581 per 10k tasks.